A balance of depth, speed and cost is what Claude's Code Review provides by default. Owners can choose among three levels of thoroughness, with Quick at the fastest and least costly end and Deep at the slowest and most costly end. The balanced option, which Anthropic's Claude changelog identifies as the default, is the review level named Standard.